A plugin author asked Claude Code to inspect some files inside an installed plugin under `~/.claude/plugins`. That plugin's directory had a `.claude/skills` folder, and he expected its skills to become available as soon as Claude touched files nearby. They never appeared. The reason is a change to nested skill loading, the mechanism that loads a `.claude/skills` folder when Claude works on files in that part of the tree. Claude Code 2.1.321 (November 9, 2026) changed it so that `.claude/skills` folders located inside `~/.claude/plugins` no longer load when Claude works on files there. The missing skills are expected on that version, and editing or reading more files in the same directory will not trigger them. The change named only folders inside `~/.claude/plugins`. Running `claude --version` shows whether his installation includes it.